Priyanka, a mobile developer at a furniture retailer, has cloned Zoom's sample code for an in-app support chat and is confused. The class she is reading is called `ZMLiveSDKWebviewController`, yet Zoom's documentation never seems to use that wording, and she wonders whether she downloaded the wrong project.

The different wording alone does not mean that she did. The versioning and drift reference of the virtual-agent skill, part of the partner-built Zoom plugin in anthropics/knowledge-work-plugins, records this as naming drift. Zoom's current docs and product naming say "Virtual Agent". The sample repo still includes three legacy terms:

- "virtual-assistant"
- "liveSDK"
- `ZMLiveSDKWebviewController`

When Priyanka meets one of these in the samples, she can read it as older naming, and she can search the current docs under "Virtual Agent".